**Steps that must come first when replacing a compromised MCP tunnel**

Recovery from an MCP tunnel compromise in Claude Enterprise contains several pairs of actions whose order is fixed. All of them apply to a tunnel that an Owner has archived and whose stack is stopped.

**Evidence precedes deletion.** The stored credentials are deleted so that a new install doesn't use the old certificate authority (CA) again, and the deletion includes your own CA if you deployed one. When your security team needs evidence, one copy is placed in encrypted offline storage beforehand and kept. Backups are deleted when no install uses the CA.

**Running resources precede credentials.** An install made with `kubectl apply` has the resources in its manifests deleted from the cluster before the credentials are removed, which leaves nothing from that install able to run.

**Rebuilding precedes setup.** A cluster or host that could be compromised is rebuilt or replaced. Only then do the Owner and the engineer follow the Helm or Docker Compose setup, using new tokens and a new CA, and add the connectors again.

**File edits fall between creation and install.** Helm values or a Docker Compose `.env` may be kept, except when the old tunnel's banner said "This is a beta tunnel." The new tunnel's ID and domain go into kept files after the Owner creates that tunnel and before you install.

**Recording precedes overriding.** With a reused Argo CD Application, note the current `setup.skip` value, then set `setup.skip: false`. The earlier value and automated sync come back after the first successful sync.